The cold-start-interview skill of `legal-builder-hub`, a plugin in Anthropic's anthropics/claude-for-legal repository, begins with a preamble of three or four short lines. It states that `legal-builder-hub` "is for finding, installing, and managing community-contributed legal skills." It then redirects anyone after a practice-area workflow: such users should install one of the `legal-*` plugins directly. The preamble also points to a command for seeing what is out there:

```
/legal-builder-hub:registry-browser
```